**What will I be able to do after AI Fluency for Scientists?**

The Claude Academy course AI Fluency for Scientists (beta) states three outcomes. By the end, you should be able to get help analyzing sensitive data without sharing the data itself. You should also know how to ask for answers you can check, meaning answers that show the code, the assumptions and the sources behind them. The third skill is delegation: handing off a whole workflow to AI and then testing whether you can trust the result. The course teaches these to working life scientists across 40 lessons, most of which are hands-on exercises in Claude.